**Q: A tool surprised me, but it wasn't an incident. Format for that in the On-Call Kit log?**

Write a GOTCHA entry. In `lessons.md`, the living incident log of Anthropic's On-Call Kit (anthropics/oncall-kit), it is a single line in this form:

```
- GOTCHA ({{date}}): {{the surprise, and the rule it implies — one line}}
```

The line holds three things: the date in parentheses, the surprise, and the rule that the surprise implies. It is meant for tool or environment surprises. Unlike the log's incident and investigation entries, it has no heading, no table and no separate fields to fill in.